**Say an agent on self-hosted Claude Managed Agents needs to think, then edit a file. Which process handles which step?**

The model step goes through the server, and the file edit goes through a worker. `cma-server` serves the API, runs the agent loop, stores agents, sessions, and session history, and calls your inference provider when the agent needs the model. It never executes an agent's shell or file tools.

Those tools belong to workers, which are programs that poll the server for work and run the shell and file tools in your sandboxes. In your example, the server makes the model call, and a worker takes the resulting work from the server and performs the edit in a sandbox.